Claude Fable 5.2 reads the thinking blocks that Claude Opus 4.8 produced in earlier turns of a Messages API conversation. Thinking blocks are the content blocks of type `thinking` that carry a model's reasoning. When a conversation begins on `claude-opus-4-8` and continues on `claude-fable-5-2`, the reasoning from the Claude Opus 4.8 turns is kept and remains available to the newer model.